**Q: I'm new to Claude Code. Can I ask it what it's able to do, or do I have to go and read the manual?**

You can ask it. In Claude Code, Claude answers questions about its own features and limitations, and it can explain complex subjects like MCP integration, enterprise configurations and advanced workflows. Specific questions get you detailed answers, for instance "how does Claude Code handle permissions?" or "how do I configure Claude Code for Amazon Bedrock?"

When you want the answer to come from the current documentation, tell Claude to check the Claude Code docs:

```text
check the Claude Code docs: can Claude Code create pull requests?
```